A cloud architect doubts that a general-purpose AI model can say anything useful about his company's bill. The model has never seen his applications, his teams or the way they share infrastructure.

Pelanor designed its FinOps (cloud cost management) platform around that gap. According to Anthropic's case study, Pelanor built the platform to make Claude an expert in each customer's specific cloud environment. Instead of only showing billing data, Pelanor maps the relationships between infrastructure costs and business activities. The mapping connects spending to applications, features, teams and even individual users. That is what lets Claude, on Pelanor's platform, trace a cost increase to its cause in a particular company's environment. Pelanor originally selected Claude 3 Opus and went on to adopt later releases, including Claude 4 Opus.